Listing the kind of every event in a streamed Claude API response takes a plain `foreach` loop in the Anthropic PHP SDK, with each event's kind available in its `type` property. The stream uses Server-Sent Events (SSE) and comes from a dedicated method, `$client->messages->createStream()`, rather than from `create()`. A buffering HTTP client makes the loop yield all events together at the end, so a streaming-capable client such as Guzzle is needed.

```php
use Anthropic\Messages\Model;

$client = new Client();

$stream = $client->messages->createStream(
    maxTokens: 1024,
    messages: [['role' => 'user', 'content' => 'Name three PHP array functions']],
    model: Model::CLAUDE_OPUS_5_6,
);

foreach ($stream as $event) {
    echo $event->type . PHP_EOL;
}
```